A recipe-planning service swaps its cloud identity token for Claude API access. This worked until the team opened the trust rule to a second workspace for experiments, and now the swap fails.

In Workload Identity Federation, each federated token is scoped to exactly one workspace. How that workspace is chosen depends on the federation rule, the Claude Console resource that maps an incoming identity token to a service account. When the rule is enabled for a single workspace, the minted token is scoped to that workspace. When it is enabled for several workspaces, or for all of them, the exchange request has to set `workspace_id` to one of the enabled workspaces, and leaving it out makes the exchange fail. The recipe team's fix is to set `workspace_id` in the exchange request to the workspace the service should run in.